**Worked example: reaching a 10.8% WACC in the initiating-coverage skill**

Task 3 (Valuation Analysis) of the initiating-coverage skill, part of the equity-research plugin in Anthropic's anthropics/financial-services repository, illustrates the weighted average cost of capital (WACC) with sample numbers. All figures below are illustrative.

**Cost of equity.** The skill applies the capital asset pricing model (CAPM): risk-free rate plus beta times the equity risk premium. The risk-free rate is the 10-year Treasury yield, whose current level must be checked; 4.0-4.5% as of late 2024 is cited as an example. Beta comes from Bloomberg/FactSet or a peer average, and the premium is 5-6%, a historical average.

```
Cost of Equity = 4.2% + 1.3 × 5.5% = 11.35%
```

**Cost of debt.** This is the current borrowing rate or the implied yield on bonds. A private company uses the risk-free rate plus a credit spread based on rating. Multiplying by (1 - tax rate) gives the after-tax figure.

```
Cost of Debt (after-tax) = 6.5% × (1 - 25% tax rate) = 4.875%
```

**Weights.** Market values are used rather than book values. Equity (E) is share price times shares outstanding, and debt (D) is total debt, with book value used if the bonds are not traded. Total value (V) is E + D. Here E is $5,000M and D is $500M, so V is $5,500M, E/V is 90.9% and D/V is 9.1%.

**The result.**

```
WACC = (E/V × Cost of Equity) + (D/V × Cost of Debt × (1 - Tax Rate))
WACC = (90.9% × 11.35%) + (9.1% × 6.5% × (1 - 25%))
WACC = 10.32% + 0.44% = 10.76%
```

The example rounds 10.76% to 10.8% for the base case.